**Q: An MCP tool call comes in with a workload authorization grant from self-hosted Claude Managed Agents. Can I pull the end user's identity out of it?**

No. A workload authorization grant in self-hosted Claude Managed Agents identifies the agent, not a user. It carries these values:

- The agent's ID
- A tenant ID
- A workspace ID
- Any scope set on a `wag` vault credential
- Any authorization server tenant (`aud_tenant`) set on that credential

The tenant and workspace IDs won't help you tell callers apart either, because in the documented grant setup both are always `default`. Read the grant as a statement about which agent is acting, together with the scope and `aud_tenant` that you configured on the `wag` credential.